Computer use on Claude Opus 4.8, in which the model operates a computer from screen images, has two lower-cost resolution options for particularly cost-sensitive workloads: 720p and 1366×768. Both deliver strong performance. The ideal settings for a given use case should come from your own testing. Trying different settings of the effort parameter, which trades intelligence against token spend, can also help tune how Claude Opus 4.8 behaves.